A cost spreadsheet for a tool-enabled Claude API application needs one line that the developer never wrote any text for. After messages, tool definitions, Claude's `tool_use` calls, returned `tool_result` blocks and generated output are tallied, a further per-model amount remains, for example 285 tokens on Claude Opus 5.6 with the default `tool_choice` of `auto`. It is added to the normal input and output tokens in the total cost. The amount comes from the system prompt that the API automatically includes to enable tool use whenever `tools` is used.